Every month a finance analyst asks for a table of which Claude models the company has switched on and how much effort each is allowed. An administrator has been copying the values by hand.

A script can read them from the Compliance API:

```bash
curl https://api.anthropic.com/v1/compliance/organizations/$ORGANIZATION_ID/settings \
    -H 'anthropic-version: 2026-10-21' \
    -H "Authorization: Bearer $ANTHROPIC_COMPLIANCE_API_KEY"
```

In the `settings` array, `model_access` gives the organization-wide access setting for each model that is publicly available without separate approval. Each entry in its `value` has `api_name`, which names the model; `enabled`, which says whether the model is turned on for the organization; and `max_effort_level`, the organization-wide effort limit. That limit is `low`, `medium`, `high`, `xhigh` or `max`, or null when none is set.

The table shows organization-wide values only. What a member can use also depends on other factors, such as custom roles and offers that the organization redeemed.